While you wait for zero data retention (ZDR) access, a request to a Claude model covered by your terms fails when it goes through the workspace meant for eligible customers. Leave that workspace's retention setting alone, since enabling 30-day retention there is not the way to make the failure go away. Your Anthropic account team is the contact if the failure persists or if the workspace shows standard data retention. The statuses to expect in the meantime are `404` or the `400` error for model-specific data retention requirements.